A freelancer has taken over a client's web app in which staff edit inventory in a table that looks and feels like a spreadsheet. The component's name turns up throughout the code, and he wants to know what kind of question would bring the right specialist help into play when he asks Claude about it.

The table is Handsontable DataGrid, a JavaScript data grid with spreadsheet-like UX, and the matching help is the `handsontable` skill in the Handsontable Skills plugin on the Claude marketplace. The skill's description says to use it whenever the user asks about Handsontable DataGrid. It also gives triggers, meaning words whose mention signals that the skill applies, and these include "handsontable", "HotTable" and "data grid". A question from the freelancer that mentions "HotTable" or the app's "data grid" therefore matches the skill's stated triggers.